A contractor maintaining tooling for an architecture firm has an error handler that only prints the HTTP status when removing a key configuration fails. The staff see "400" and have no idea what went wrong.

The Claude API's Delete External Key endpoint (`DELETE /v1/organizations/external_keys/{external_key_id}`) gives more detail in the response body. Its specific error codes appear as the value of `error.details.error_code`. The contractor's handler should read that field and branch on it. The endpoint lists two codes: `external_key_in_workspace_policy`, with HTTP status 400, and `sandbox_egress_restricted`, with HTTP status 403.

The handler also needs a fallback branch, since the endpoint can return the general HTTP errors of the Claude API as well, just as any method can.